An access token for an MCP server has no place in the definition of a Claude Managed Agents agent. When a Go program declares the server on the agent through the beta SDK, the entry goes in without auth. The token is saved instead as a credential that records the server URL it belongs to, and the object that holds such credentials is called a vault. A session later attaches that vault by ID.

```go
credential, err := client.Beta.Vaults.Credentials.New(ctx, vault.ID, anthropic.BetaVaultCredentialNewParams{
    DisplayName: anthropic.String("Alice's Slack"),
    Auth: anthropic.BetaVaultCredentialNewParamsAuthUnion{
        OfMCPOAuth: &anthropic.BetaManagedAgentsMCPOAuthCreateParams{
            MCPServerURL: "https://mcp.slack.com/mcp",
            AccessToken:  "xoxp-...",
        },
    },
})
```